A value of `mcp_other` on a Claude Code tool span means that an MCP tool ran and its name was replaced so that no user-chosen name is included. Not every MCP tool gets that label: names fitting a few fixed shapes are kept unchanged, for example `playwright` tools called `browser_*`, and built-in tools keep their own names too. The attribute that behaves this way is `tool_name_safe` on `claude_code.tool`, part of Claude Code's beta OpenTelemetry tracing, and it needs v2.1.268 or later.